A medical-billing startup signed a Business Associate Agreement (BAA) with Anthropic and has never had Legacy Zero Data Retention (ZDR). It has an internal finance-reporting assistant that touches no patient data and a claims parser that does, and it wants extra safeguards on the first.

On Claude Platform, the arrangement for a BAA without Legacy ZDR uses two organizations. Enterprise Frontier Safeguards (EFS), which is in beta, goes in an organization where no workspace contains protected health information (PHI), so the finance assistant lives there. The claims parser and any other PHI workload run in a separate organization with HIPAA readiness turned on. The split is needed because EFS isn't covered under the BAA, and an organization carrying Anthropic's no-PHI record can't enable HIPAA readiness.